**Q: I was going to detect refusals by searching Claude's output for apologetic phrases. A colleague says there's a better way. Is there?**

Your colleague is right. On the Claude API, a refusal response has a defined set of fields, so your code can read those fields and skip the phrase matching. The timing is documented as well: you can look up when a refusal arrives and place your check at the right point in your response handling. Both the fields and the timing are in the Refusal responses reference. To tell kinds of refusal apart, there is also a refusal category, whose values are defined in the Refusal categories reference.